Sofia has just created a place for her support agent's notes and is designing a database table for the reply. She needs to know which value to save so she can hook those notes up to a session later.

Her call, `POST /v1/memory_stores` in the Claude API (beta), creates a memory store, a named container for agent memories. It returns a `BetaManagedAgentsMemoryStore` object. The value to save is `id`, the store's unique ID in the form `memstore_...`, which she uses to attach the store to a session.

The other fields are `type` (always `"memory_store"`), `name`, `description`, `metadata`, `created_at`, `updated_at` and `archived_at`. The timestamps use RFC 3339, for example `2019-12-27T18:11:19.117Z`. Her `archived_at` column must allow nulls, since that field is a string or `null`.